Create Skill Version, the Claude API's beta method at `POST /v1/skills/{skill_id}/versions`, has five specific error codes that come with HTTP status 400:

- `claude_code_key_creator_not_member`
- `cmek_key_disabled`
- `cmek_key_network_blocked`
- `organization_on_hold`
- `storage_quota_exceeded`

Each one appears as the value of `error.details.error_code` in the response body. The method can also return the general HTTP errors that apply to any method.